**Project Memory and Incognito Chat in the Claude App: A Comparison**

The Claude app has two features that limit how context travels between conversations. Project memory is part of memory, the feature with which Claude retains a user's professional context and work patterns, including team processes, client needs, project details and priorities. Incognito chat is a type of conversation that stays outside memory altogether.

| | Project memory | Incognito chat |
|---|---|---|
| What it does | Claude creates a separate memory for each project when the user works with projects. | The user gets a clean slate that neither uses memory nor adds to it. |
| Effect on other context | Unrelated details from concurrent initiatives are not mixed. | Regular memory and conversation history remain untouched. |
| Anthropic's examples | Product launch planning stays separate from client work. | Sensitive brainstorming, confidential strategy discussions, or a fresh conversation without earlier context. |

The difference lies in whether context is retained. Project memory keeps context within a boundary, and Anthropic describes these project boundaries as a safety guardrail that keeps sensitive conversations contained. It suits the continuing work that Anthropic cites for memory in general: sales teams keeping client context across deals, product teams maintaining specifications across sprints, and executives tracking initiatives without constantly rebuilding context. Incognito chat suits a conversation that should leave nothing in memory.

One condition applies to Incognito chat. For people using memory on a Team or Enterprise plan, their standard data retention settings still apply.